**Q: An MCP server I use attaches an interface to one of its tools (MCP Apps, I think it's called). How do I show that UI in my TypeScript Agent SDK application?**

Your application finds the resource's URI, fetches it and renders it. When a server attaches an MCP Apps UI resource to a tool, the tool's `_meta` in `McpServerStatus` holds a `ui://` URI under `ui.resourceUri` or under the older spelling `ui/resourceUri`:

```typescript
function uiUri(meta?: Record<string, unknown>) {
  const ui = meta?.["ui"] as { resourceUri?: string } | undefined;
  return ui?.resourceUri ?? (meta?.["ui/resourceUri"] as string | undefined);
}
```

Fetch that URI with `readMcpResource()`, then render the resource in your app. `_meta` requires Agent SDK v0.3.280 or later and arrives only when the `init` system message's `capabilities` array lists `mcp_tool_ui_meta_v1`.